Long gaps on a stream while a big tool argument is being written come from the way the Claude API handles tool input by default: it buffers and validates each parameter before sending any of it. Giving up that validation guarantee for one tool lets its input flow as it is produced, and the choice is made tool by tool. The feature that makes this trade is called eager input streaming, and the setting is `eager_input_streaming: true` on the user-defined tool. (Tools with `strict: true` remain checked on Claude Opus 5.6 and Claude Sonnet 5.6.)